Turning on web access for an agent in Claude Managed Agents does not extend that access to grading. An agent may have `web_fetch` enabled for reading URLs and `web_search` enabled for finding pages, and in a multiagent session its domain lists layer with those of its callers and the coordinator. One component has neither tool regardless of those settings: the outcome grader.